**Write-only secrets**

"Write-only" describes how a vault, the credential store in Claude Managed Agents (beta), treats secret values. You can put a secret in, and you can later overwrite it with an update, but no read of the vault returns it. Reading yields metadata only. This holds for the workspace members with the developer role or above who are allowed to create, read and attach vaults.